**Compare the version numbers before scheduling downtime**

Put your installed version of self-hosted Claude Managed Agents next to the new one. If the first or second number differs, plan a maintenance window, since the server can't be reached while releases are switched, and finish extracting the archive and copying settings ahead of it. If the third number alone differs, no migration runs, no backup or "From" changes (the per-release change lists) are required, and on Kubernetes the servers may keep serving. That second case is called a patch release.